# Four mistaken beliefs about Compliance API 503s

**"Nothing was deleted, so the project is intact."** The message "The delete was not run, and nothing was deleted." (error code `deletion_not_run`) comes from the project and file deletes of the new projects experience, and it reports on one request only. A previous call for that project may have removed some of its sessions, or the whole project. Check its state.

**"Any 503 succeeds if you keep retrying."** The same deletes can answer with the code `organization_data_location_unknown` and the text "Anthropic cannot establish where an organization's data is stored, so nothing was deleted." Its `x-should-retry` header is `false` every time, and resending produces the identical response. When the content still has to go, send the `request-id` response header to your Anthropic representative.

**"A broken encryption key shows up as `not_captured`."** It never does. For local sessions (those run on users' machines), a customer-managed encryption key that cannot decrypt content makes the messages endpoint return the "Captured content" 503, worded exactly like the transient version. Only repetition for that organization points to the key. Stop walking its transcripts and look up the key's status in your key management service.

**"A saved page token picks up where the export stopped."** After a day it may not. A messages page cursor expires 24 hours after the first page of its walk. A list page token past 24 hours is accepted, but the API re-evaluates it against the current retention boundary, so sessions can be skipped. A later run that retries after a 503 should begin either walk again with no `page` parameter.